A Claude user may want to see how the paid plans compare, find out how to manage a subscription, or learn how usage limits work. For Pro, Max, and Ultra, all three questions lead to the same place in the Claude Help Center, which is the collection titled "Pro, Max, and Ultra plans".